Claude Code gives an Agent Skill broad connectivity and asks for restraint with packages. A Skill, which is a filesystem-based set of instructions and optional scripts, has the same network access there as any other program on the user's computer. Global package installation is discouraged. A Skill should install packages locally only, so that it avoids interfering with the user's computer.